A technical writer keeps a dozen custom commands and agent definitions in her docs repository. She switches Git branches while Claude Code is running and six of those Markdown files change, yet her change notifier reports just one entry, and the path in it is a folder.

Her notifier is a Claude Code `ConfigChange` hook, which runs when a configuration file changes during a session, and nothing is broken. When several skill, command, or agent files change together, as on a branch switch, the hook can run a single time for the whole batch. The `file_path` input field then names either one of the changed files or the folder containing them.

Her script should not count on one run per file, nor assume that `file_path` always points at a file. To list every change, it has to inspect the folder itself.